**How long do we have to answer a Safety Case?**

*Anthropic sent us a Safety Case and we only noticed it two days later. When is our answer due, and does the clock start when we first open it?*

The window runs from the Safety Case's `created_at` timestamp, not from when your team sees it. You have 7 calendar days from that time, so weekends count, and two of your days are already gone. Within the window, investigate by reading the flagged messages, then respond to tell Anthropic what you found. With the Safety Cases API, which is in beta and belongs to the Compliance API, the response is one request. It carries your `determination` for the case, either `violation` or `no_violation`.